To see how an admin changed an organization marketplace setting, compare the before and after strings that the Claude Compliance API activity feed (`GET /v1/compliance/activities`) records. The earlier value is in `previous_value`, where an empty string shows that the setting had not been set. The new value is in `current_value`, where an empty string shows that the setting is not set anymore. A `type` of `default_installation_preference` or `unspecified` says which setting is meant. These three fields make up each entry of `updates` on a `marketplace_updated` activity.